**Cleanup steps that remove less than expected in Claude Tag**

Two actions can look like a cleanup of what Claude Tag (Claude in Slack) has stored, yet neither is complete. Making a public channel private leaves earlier saved items where they were, and the reverse switch behaves the same way. Removing a saved memory leaves the transcripts intact. An admin who wants stored data deleted has to act at the level of the workspace or the channel. The second action falls short because Claude Tag treats memory files and transcripts as distinct records.